**`client.messages.create` with one tool (Python SDK)**

`client.messages.create` sends a Messages API request to Claude, and for tool use it also takes `tools` and `tool_choice`. Below, `client` is an `anthropic.Anthropic()` instance and `tools` is a list containing one tool definition, `create_calendar_event`. The request targets `claude-opus-5-6`, sets `max_tokens` to 1024, and uses `tool_choice` type `auto` with `disable_parallel_tool_use` set to `True`.

```python
response = client.messages.create(
    model="claude-opus-5-6",
    max_tokens=1024,
    tools=tools,
    tool_choice={"type": "auto", "disable_parallel_tool_use": True},
    messages=[{"role": "user", "content": "Schedule a 30-minute sync on Monday, March 30, 2026 at 10am."}],
)
```